A one-time credential warning on stderr from the Anthropic C# SDK v13, in the log from the Go SDK v2, or on `System.err` from the Java SDK v3 can point to an environment with two Claude API credentials. These SDKs warn once when no credential was passed in code and both a key and a token are present. The key is the one used in that case: `ANTHROPIC_API_KEY` is chosen over `ANTHROPIC_AUTH_TOKEN`.